Writing a validator for a gardening-supply reorder agent's request builder, a developer needs the list of keys permitted on the entry that gives Claude web browsing. So far the validator lets any key through.

For the browser use tool on the Claude API, the entry in `tools` has a `type` of `browser_toolset_20260801` and no `name`. Three further fields are accepted: `configs`, `cache_control` and `allowed_callers`. `configs` is keyed by member name and holds per-member settings, as in this entry:

```json
{
  "type": "browser_toolset_20260801",
  "configs": { "hold_key": { "enabled": false } }
}
```

The browser tool is a client toolset, meaning Anthropic defines it and the application runs every call. The rules that these three fields share with the computer use toolset are the general rules for client toolsets; the defaults, such as which members start enabled, are specific to the browser.